**Forgetting the beta header on Linked billing user profile calls**

Leaving the beta header off a request fails differently depending on which Linked billing call a back end makes in Claude Platform OAuth (beta). Checking whether a customer is linked with `GET /v1/user_profiles/{id}` fails with `400`. Unlinking the customer with `POST /v1/user_profiles/{id}/unlink` fails with `404`, the status that both calls also give for a user profile that doesn't exist. An unlink that reports "not found" for a profile ID known to be valid therefore points to a missing `anthropic-beta` value, `user-profiles-search-2026-08-30`.